**I assumed anything a worker sends to the coordinator is its finished result. One of them looked like a question, though. Can that happen?**

It can. On the primary stream of a Claude Managed Agents multiagent session (beta), which is the session-level stream showing the coordinator's trace, `agent.thread_message_received` means that an agent sent the coordinator either a report or a question. Read `content` before filing it as a result. The sender is identified by `from_session_thread_id` and `from_agent_name`.

The general meaning is broader: a message from another thread arrived on the thread whose stream carries the event. The "agent to coordinator" reading holds on the primary stream. On a subagent's own stream, the subagent is the one receiving.